A reliability engineer is writing failure handling for a service that bars integrations from her company's Claude organization. So far the service logs only the HTTP status, which leaves her guessing about why a call failed.

The Set Connector Request Block endpoint can return the general HTTP errors plus two specific codes, each found at `error.details.error_code` in the response body:

- `sandbox_egress_restricted`, with HTTP status 403.
- `block_not_recorded`, with HTTP status 503. The members waiting on the connector were denied, but the Connector Request Block could not be recorded, and repeating the request finishes it.

Logging that field tells the cases apart. If the directory stops showing the connector before the retry, the repeat returns `404`, and denying its Connector Request with `block` sets the block. The Connectors API is in beta for Claude Enterprise organizations only, excluding those with HIPAA readiness enabled.